**Q: For the last step of a task my agent adds a structured-output format so the answer parses cleanly. Messages are untouched, yet the Claude API cache misses. Why?**

Setting or changing a structured-output format is itself a prompt-cache breaker. Several request parameters invalidate the cache mid-task even when the text is identical:

- changing `thinking` or top-level `effort` between requests (treat either as starting the cache over)
- setting or changing a structured-output format
- switching `speed`
- changing a task budget partway through the task

Audit your loop for all four, since an agent that varies one of them often varies others. One thing you can leave off the list: sending `effort` explicitly at the model's default value. That is the same as omitting the parameter, so it keeps the cache intact.